**Questions from an engineer moving from Amazon Bedrock to Claude Platform on AWS**

*Both products go through my AWS account. Does the same company process my prompts?*
No. On Claude Platform on AWS, Anthropic operates the stack and is the data processor for inference inputs and outputs, while AWS processes billing and identity metadata. When AWS must be the sole data processor, the right product is AWS-operated Claude in Amazon Bedrock (`bedrock-mantle`), and the workload should run there.

*My role has the `aws-external-anthropic` actions. Is that enough?*
It is not. Any principal calling the API, whether by SigV4 or by API key, must also be allowed `sts:GetWebIdentityToken` and `sts:TagGetWebIdentityToken`. A missing one produces a 403 `permission_error` whose message identifies the denied action. Administrator access covers both. Among the five AWS managed policies, so do `AnthropicFullAccess`, `AnthropicLimitedAccess`, and `AnthropicReadOnlyAccess`. A custom policy has to grant the pair explicitly. Separately, outbound web identity federation must be enabled once for each AWS account new to the platform, a step that Bedrock does not require.

*Can I reuse my Bedrock cost estimate?*
Rebuild it. Claude Platform on AWS has its own pricing, which involves Claude Consumption Unit rates, and discounts negotiated for Bedrock do not transfer automatically.

*Will the model I choose stay available indefinitely?*
Plan for it to be replaced. Anthropic retires older Claude models on a regular basis as safer and more capable ones launch. It publishes a list of all API deprecations that includes recommended replacements, so check that list when you select a model and again while the application is in production. New models and features typically reach Claude Platform on AWS on the same day as the Claude API, with some feature limitations.